**Briefing: the tool set of CREparser Lease Abstraction**

**What it is.** CREparser Lease Abstraction is listed in the Claude marketplace as a connector that can be added to Claude. Its product is the lease abstract, a summary of a lease's terms, and in its abstracts every term is linked to the highlighted clause behind it.

**What the listing claims about checking.** Nothing is displayed, the listing says, until CREparser has found every quoted clause in the lease PDF and checked each figure and date.

**How many tools there are.** The listing names 19 tools. Fifteen begin with `lease_`, two with `loi_` and two with `consent_`. LOI is short for letter of intent, a document that the connector checks against the signed lease.

**Names that refer to uploads, PDFs, reading, searching and deleting (eight):**

- `lease_prepare_upload`
- `lease_open_upload`
- `lease_combine_pdfs`
- `lease_read_pdf`
- `lease_read_pages`
- `lease_search_text`
- `lease_refresh_pdf_access`
- `lease_delete`

**Names that refer to templates, reviews, export and the account (five):**

- `lease_save_template`
- `lease_save_review`
- `lease_load_review`
- `lease_export`
- `lease_account`

**Names that refer to validating and showing (six):** `lease_validate_abstract`, `lease_show_abstract`, `loi_validate`, `loi_show`, `consent_validate` and `consent_show`.

The listing presents the tools as a single list of names. The three groups above are drawn from the wording of those names.